**Q: I'm adding validation to my cleanup script. Skill IDs always look like `skill_` plus a fixed number of characters, right? I'd like to check that with a regex before calling the delete endpoint.**

Avoid that check. The Claude API's Delete Skill endpoint (beta, `DELETE /v1/skills/{skill_id}`) has a single path parameter, `skill_id`, which is a string that uniquely identifies the skill. An example ID is `skill_01JAbcdefghijklmnopqrstuvw`, but the format and length of skill IDs may change over time. A regex built around today's prefix or character count could later reject valid IDs. Have your script treat the ID as a plain string and put it into the URL unchanged.